A site reliability engineer sets strict certificate checking in a main config file, then discovers that an included file loaded later had quietly replaced her value. She wants a review that treats such silent overrides as places worth examining.

The Configuration Interaction Audit, stage 3 of the attack-surface-analysis skill in the Claude Security plugin for Claude Code, does this during its first step. Claude records the resolution order of the configuration: precedence across sources, last-write-wins rules, includes, conditional configuration blocks, and reload semantics.

Every path by which a security-relevant setting is silently overridden by a later or higher-precedence source counts as an interaction site. The included file that replaced her value is one such path.